**Statement counts as a first pass over the EFS Terraform file**

Counting policy statements shows quickly whether a review has missed something. The counts below come from the seven-role Terraform file that sets up a customer-held Amazon S3 bucket for Enterprise Frontier Safeguards (EFS) on Claude Platform. Anthropic publishes that file for review only. The customer runs only the file from the **Connect storage** dialog box.

*Two statements.* The policy `anthropic-media-erasure` holds `ListMediaVersions` and `HardDeleteMediaVersions`. Both stop at `media/*` and `safeguards-data/media/*`. It has no `s3:GetObject`, `s3:PutObject`, `s3:DeleteObject` or KMS action.

*Three statements.* The transcripts and review roles share one trust policy layout, which decides who may assume them. `AnthropicRolesAssumeWithExternalIdAndPurpose` allows `sts:AssumeRole`, `AnthropicRolesNameTheirPurpose` allows `sts:SetSourceIdentity`, and `OnlyNamedRolesMayRemove` denies `sts:AssumeRole`. Each Allow tests `aws:PrincipalOrgID`, the role's `sts:SourceIdentity` values, its caller ARN pattern, and that the caller is not a role under a path. Only the `sts:AssumeRole` Allow also tests `sts:ExternalId`.

*Nine statements.* The policy `anthropic-verify` serves "Test setup" and later checks, and it splits four and five. `ProbeUnderVerifyPrefix`, `ListVerifyVersions`, `ReadBucketConfiguration` and `EncryptAndDecryptThroughS3` have no special comment. `ReadInventoryManifests`, `ListInventoryReports`, `ReadBucketTags`, `ReadIntelligentTieringConfiguration` and `DescribeBucketKey` are each commented as a call that Anthropic did not make when the file was written, granted so that a later use needs no update.

*Eleven outputs.* The file closes with one ARN for each role: `IngestRoleArn`, `ReadRoleArn`, `MaintenanceRoleArn`, `MediaErasureRoleArn`, `VerifyRoleArn`, `TranscriptsRoleArn` and `ReviewRoleArn`. The remaining four are `BucketName`, `BucketRegion`, `KeyArn` and `TemplateVersion`.